# Why Microsoft 365 asks Claude Desktop users to sign in again

A one-time repeat sign-in met people who had connected Microsoft 365 before updating to Claude Desktop v4.29.0 (2026-10-27). That release tied every user's saved sign-in to four values: `clientId`, `tenantId`, `azureCloud` and `continuousAccessEvaluation`. An administrator who edits even one of them sends users back to a fresh sign-in. The connector concerned is the entry in the managed key `managedMcpServers` that has `server: "microsoft365"`.